**I'm a bit nervous about hooking our books up to an AI. If I connect Pennylane to Claude, can Claude see everything in our account, even things my own login can't open?**

No. The Pennylane connector, which links the Pennylane accounting platform to Claude, shows Claude only the data that the signed-in user can already see in Pennylane. Anything hidden from your login stays out of Claude's reach as well. The access is also read-only. Within those limits you can ask Claude about your Pennylane data, including invoices, bank transactions, the ledger, financial statements and VAT.